The build of a trivia-night question writer breaks on the import of `AnthropicOkHttpClient`. Its developer had declared only `anthropic-java-core`, reasoning that "core" sounded like everything essential.

That class lives elsewhere in the Anthropic Java SDK. The `anthropic-java-client-okhttp` artifact depends on OkHttp and exposes `AnthropicOkHttpClient` and `AnthropicOkHttpClientAsync`. The core artifact holds the SDK logic and leaves OkHttp out.

For an app that is content with the default HTTP client, the fix is to depend on `anthropic-java`. That artifact has no logic of its own. It depends on both `anthropic-java-core` and `anthropic-java-client-okhttp` and exposes the APIs of the two, so one Gradle line brings in what the app needs:

```kotlin
implementation("com.anthropic:anthropic-java:3.27.0")
```

After the change, `com.anthropic.client.okhttp.AnthropicOkHttpClient` resolves, and so does `com.anthropic.client.AnthropicClient`.